The Fireflies connector listing in the Claude marketplace suggests requests to try with Claude. They include "Catch me up on the standup I missed this morning.", "Clip the part where the customer describes their onboarding problem." and "What are the top objections across our sales calls this quarter? Give me a report." Two more are "Prepare me for tomorrow's call with Acme from our past meetings and Slack threads." and "Go through this month's customer calls and list every feature request and who asked."